`/v1/organizations/spend_limits` is the base path of the beta Spend Limits endpoints in the Claude API. Two operations act on that path directly, and the HTTP method decides which one runs. A `POST` request is the Set Spend Limit operation, which sets a spend limit. A `GET` request is the List Spend Limits operation, which lists the spend limits of the organization.

```
POST /v1/organizations/spend_limits
GET  /v1/organizations/spend_limits
```